To end a long task after roughly 3,000,000 tokens, multiply the number of automatic summaries by the threshold that triggers them. With a 100,000-token threshold, the thirtieth summary reaches the budget, and a user message then asks Claude to finish. In the Claude Messages API this uses the beta threshold compaction edit `compact_20260112` with `pause_after_compaction`, shown here in the Python SDK.

```python
client = anthropic.Anthropic()
messages = [{"role": "user", "content": "Refactor my web scraper"}]
TRIGGER_THRESHOLD = 100_000
TOTAL_TOKEN_BUDGET = 3_000_000
n_compactions = 0
edit = {
    "type": "compact_20260112",
    "trigger": {"type": "input_tokens", "value": TRIGGER_THRESHOLD},
    "pause_after_compaction": True,
}

response = client.beta.messages.create(
    betas=["compact-2026-01-12"],
    model="claude-opus-5-6",
    max_tokens=16000,
    messages=messages,
    context_management={"edits": [edit]},
)

if response.stop_reason == "compaction":
    n_compactions += 1
    messages.append({"role": "assistant", "content": response.content})
    if n_compactions * TRIGGER_THRESHOLD >= TOTAL_TOKEN_BUDGET:
        wrap_up = "Please wrap up your current work and summarize the final state."
        messages.append({"role": "user", "content": wrap_up})
```